**Q: Given the name, I assume canva-creator will design my marketing emails in Canva if I ask it to?**

It won't. The canva-creator skill in Anthropic's small-business plugin tells Claude not to use Canva for email rows of the campaign calendar under any circumstance: no templates, no autofill, no design copies, no asset uploads and no exports. The skill gives two reasons. Email-template autofill produces placeholder graphics when a template has more image slots than there are photos available, and variation thumbnails fail to render in chat previews. If you do ask for a Canva email design, the skill points Claude to `reference/gotchas.md` for the language to redirect you. Your emails are drafted as plain text instead.